An interview before drafting, the team's own template, explicit goals and non-goals, a trusted document as a depth reference and an owner for open questions can all be requested in one message. For a product requirements document (PRD) about saved views, the wording for Claude Cowork is:

```
Write a PRD for the saved-views problem. Interview me first about the problem, who hits it, the constraints, and how we'd measure success. Then draft it in prd-template.docx, call out the goals and non-goals, match the depth of PRD-bulk-export.docx, and flag every open question for design review.
```

Both named files sit in the folder Cowork is pointed at.